The authorization request in the Zoom OAuth PKCE (Proof Key for Code Exchange) flow goes to `https://zoom.us/oauth/authorize`, according to the PKCE guide of the Zoom plugin in anthropics/knowledge-work-plugins. Before sending it, the app generates a secret random `code_verifier` and derives the `code_challenge`, its SHA256 hash. The request carries these parameters:

```
code_challenge={HASH}
code_challenge_method=S256
```

Zoom stores the challenge during authorization, and once the user authorizes, it returns an authorization code to the app.